`max_tokens` covers more than the JSON that a Claude structured outputs response shows. Thinking tokens count toward it, and thinking is on by default for many models. Output that the response doesn't return can count as well. A response can stop with `stop_reason: "max_tokens"` before it reaches the limit, and what comes back might be short, empty, or incomplete, and might not match the schema.